**I'm still on Sonnet 4.6 through Bedrock, and a colleague uses Opus 4.6. Can we get the million-token context in Claude Code, or is that only for newer models?**

Both models can have it. On the Amazon Bedrock Invoke API, Opus 4.6 and Sonnet 4.6 reach the 1M token context window when you select their `[1m]` variant. That step separates them from the Fable models, Sonnet 5 and later, and Opus 4.7 and later, which need no suffix.

You have two ways to select the variant. The Bedrock setup wizard, which you open by running `/setup-bedrock` in Claude Code, offers a 1M context option when it pins either model. If you pinned the model by hand, append `[1m]` to the model ID.